`KeyError: 'workspace_id'` is the first thing a dairy cooperative's developer sees after wiring milk-collection route notifications into a database. His Python code treated the JSON as one flat record.

A Claude Managed Agents webhook, the signed POST that Anthropic sends when a resource changes state, has two levels:

```json
{
  "type": "event",
  "id": "whe_9d5c1f7e...",
  "created_at": "2026-03-18T14:05:22Z",
  "data": {
    "type": "session.status_idled",
    "id": "session_01XYZ...",
    "session_id": "session_01XYZ...",
    "organization_id": "8a3d2f1e-...",
    "workspace_id": "c7b0e4d9-..."
  }
}
```

The outer object holds `"type": "event"`, the event's `id`, and `created_at`, the time the event occurred. The details sit inside `data`: the kind of event, the resource's ID, and the organization and workspace IDs. On the parsed JSON, the fix is `payload["data"]["workspace_id"]`. The session column should be filled from `data.session_id`, because `data.id` is deprecated.